A marina's berth-booking agent sends Claude the same tool definitions and the same long harbor rules on every request. Planning to make both reusable, the Go developer starts sketching one marker for the tools and a separate one for the rules.

One prompt caching marker is enough. In the Claude Go SDK, the system prompt field `System` is a slice of `anthropic.TextBlockParam`. Setting `CacheControl` on its last block caches the tools and the system prompt together:

```go
System: []anthropic.TextBlockParam{{
    Text:         longSystemPrompt,
    CacheControl: anthropic.NewCacheControlEphemeralParam(),
}},
```

If the harbor rules are split over several blocks, the marker belongs on the final one. `anthropic.NewCacheControlEphemeralParam()` uses the default 5-minute TTL (time to live). Hits can be verified through `resp.Usage.CacheCreationInputTokens` and `resp.Usage.CacheReadInputTokens`.